The address 127.0.0.1:8200/mcp is where the reference storefront server of Anthropic's commerce-agents repository listens, so the shopping agent hosted on Managed Agents reaches it by way of an HTTPS tunnel or the business's own gateway. Running `python shopping-agent/managed-agents/storefront-mcp-server/storefront_mcp_server.py` brings it up. For production, a deployment makes the change set out in the identity section of the server's README. This MCP server over a `StorefrontBackend`, the piece a business is meant to replace, is kept in `storefront-mcp-server/`.